**Review request: what's missing from my approval loop?**

*In Python, I send an "allow" for every tool-use event on my Claude Managed Agents (beta) session stream. Feels too simple.*

Three pieces are missing: a check that the call is asking, a real decision, and a record of what you've answered.

```python
# for each tool-use event in the stream loop
if event.evaluated_permission == "ask" and event.id not in confirmed:
    confirmation = {
        "type": "user.tool_confirmation",
        "tool_use_id": event.id,
        "result": "allow" if approve(event) else "deny",
    }
    client.beta.sessions.events.send(session.id, events=[confirmation])
    confirmed.add(event.id)
```

`confirmed` is a set holding the IDs already confirmed in this session. `approve()` isn't part of the SDK; you write it, either asking a person or applying your own rule, and it should deny when the session is unattended. Subagent calls arrive on this same stream.